**Old-style key header in Go**

*First time touching the Anthropic Go SDK. The corporate gateway only understands `X-Api-Key`, and our machines export `ANTHROPIC_API_KEY`. How should I build the client?*

Use two options together. On Claude API version `2026-10-21` the Go SDK puts API keys in `Authorization: Bearer <key>`, so add the old header and delete the new one:

```go
client := anthropic.NewClient(
	option.WithHeader("X-Api-Key", apiKey),
	option.WithHeaderDel("Authorization"),
)
```

Because your machines export `ANTHROPIC_API_KEY`, the second option matters: `option.WithHeaderDel` keeps the key found there from going out as well. Be aware that `environments.WorkPoller` and `environments.EnvironmentWorker` are given their own key, so a hand-set `X-Api-Key` does not appear on the requests they make.